`bull-bear`, one of six skills included in the Daloopa plugin for Claude, provides a scenario framework for a given company. The Claude marketplace listing describes it as a "Bull/bear/base case scenario framework for a given company." Although the skill's name mentions only bull and bear, the framework it provides has three cases, with the base case as the third.